The `resources` object inside `claude-lock.json` maps each file managed by `ant apply` to the Claude Managed Agents resource it produced. `ant apply` belongs to Anthropic's `ant` CLI. Every key is a file path written the way the plan prints it, such as `./agents/summarizer.md`, and the entry's `id` field contains the resource ID. `jq` can extract it:

```sh
AGENT_ID=$(jq -r '.resources["./agents/summarizer.md"].id' claude-lock.json)
```

The first run of `ant apply` writes the lock file in the directory where the command was run, which should be the repository root.